Building email, analyzing how campaigns perform and managing subscribers, all through natural language prompts, are the uses named for one email marketing plugin in the Claude marketplace. The listing adds "and more" to those three tasks and says they become available once Claude is connected to the service. That plugin is MailerLite, whose tagline reads "Turn Claude into your email marketing assistant".